The NPI Registry Connector for Claude provides three tools, which its Claude marketplace listing names as follows:

- `npi_lookup`
- `npi_search`
- `npi_validate`

All three names start with the prefix `npi_`, matching the abbreviation for National Provider Identifier. The connector that supplies them gives Claude access to the US National Provider Identifier (NPI) Registry.